`@anthropic-ai/bedrock-sdk` is the package that connects the Anthropic TypeScript SDK to Amazon Bedrock.

```bash
npm install @anthropic-ai/bedrock-sdk
```

Two clients ship in it, one for each Bedrock endpoint. `AnthropicBedrockMantle` is meant for the `bedrock-mantle` endpoint. `AnthropicBedrock` is meant for the `bedrock-runtime` endpoint, where it is used with the `InvokeModel` API. Both come from the same install, so the choice between them depends on which endpoint the application calls to reach Claude.